A dream resource's `usage` field (`Usage` in C# and Go) reports the exact token totals of that Claude Managed Agents job, which are billed at standard API token rates for the selected model. Dreams are research preview jobs that rebuild a memory store from past sessions. With the Python SDK:

```python
dream = client.beta.dreams.retrieve(dream.id)
print(f"status={dream.status} input_tokens={dream.usage.input_tokens}")
```

The values update while the dream is `running`.